**Help after the code has shipped**

Once software is in production, errors need debugging, the codebase may need a large-scale refactor, and usage and performance need monitoring. Those three tasks together form the lifecycle stage called Support and scale. A developer facing any of them can use Claude Code, the coding agent from Anthropic, which is designed to assist with maintenance as well as with the four earlier stages of Discover, Design, Build and Deploy.